Responding to a turn, or stopping one, presupposes that the agent has begun a turn. A Claude Managed Agents (beta) session that is still being created has none, so events of those kinds can't be among the ones that seed it. The response events shut out of `initial_events` for this reason are `user.tool_result`, `user.custom_tool_result` and `user.tool_confirmation`. The stopping event that is likewise not accepted there is `user.interrupt`.